**Q: If I add a dozen long skills to Claude Code, does all that text get sent with every message?**

No. By default, Claude Code loads only the names and descriptions of model-invocable skills (the ones Claude may pick on its own) at session start, and Claude sees those in every request. A skill's full content enters the conversation in two cases: you invoke it with `/<name>`, or Claude loads it automatically because it is relevant.

So a long skill has a low context cost until it is used. The cost isn't zero, since each description is present in every request. The exception is a user-only skill with `disable-model-invocation: true`, which loads nothing until you invoke it.